Getting a quick federal tax estimate and finding out which filing options exist are two tasks that one Claude marketplace plugin says it handles. Its listing opens with the sentence "Get fast federal tax estimates and discover filing options with Intuit TurboTax-powered tools." The plugin making this offer is Intuit TurboTax, whose tools come into Claude once a user connects it.